Some scientific tools run as local Python functions, and others are remote services served through the open standard MCP. An AI scientist, meaning an AI agent doing research together with a person, can find and run tools of both kinds in a standardized way in ToolUniverse. That ecosystem is connected to Claude by a desktop extension for the Claude Desktop App.